After risk detection flagged her travel-booking agent, Lena turned off the tools that it didn't need. Later she looks at a session that began before the change and sees that it still has those tools. She wonders whether her edit failed.

This is how Claude Managed Agents works: existing sessions keep the tools that they started with. Changing the agent's tools leaves those sessions as they were, so the fix needs a follow-up step.

1. Interrupt any sessions that are running.
2. For each of the agent's sessions, either update its tools or archive it.

Lena should choose between the two options with care. An archive can't be undone, and an archived session can lose its files.